# Review: a draft Claude Code adoption plan for Claude Platform on AWS

The draft under review reads:

```text
Provider: Claude Platform on AWS (CLAUDE_CODE_USE_ANTHROPIC_AWS)
1. Turn on Code Review and PR Steward
2. Add Claude Approvals
3. Run Claude Code GitHub Actions
4. Use Channels
5. Rule out the desktop Code tab without a claude.ai sign-in
```

**Items 1 and 2: blocked.** Code Review, PR Steward, and Claude Approvals require signing in with a claude.ai account on a Team or Enterprise plan. Neither a third-party provider nor an Anthropic Console API key can reach them.

**Item 3: blocked.** Claude Code GitHub Actions works with a Claude subscription, the Anthropic Console, Amazon Bedrock, Google Cloud (Google managed), and Microsoft Foundry. The two providers without it are Claude Platform on AWS and Google Cloud (Anthropic managed). GitLab CI/CD has no such gap and works on every provider.

**Item 4: blocked.** Channels need a Claude subscription or the Anthropic Console. Moving to Bedrock would fix item 3 but not this one, and neither Google Cloud offering nor Microsoft Foundry supports Channels.

**Item 5: too strict.** Claude Code Desktop is a partial exception to the claude.ai requirement. Gateway routing can be configured in the app or by an administrator. Claude Desktop on 3P also runs the Code tab on its supported cloud providers, on a self-hosted LLM gateway, or on the Claude API with an Anthropic Console API key. Confirm whether our provider is among the supported ones before deciding.

**Recommendation.** A Claude subscription on Team or Enterprise satisfies the provider and plan conditions for items 1 through 4.